**Keeping Claude Code on Sonnet and Haiku, Default included**

A team may want every model choice in Claude Code to be a Sonnet or Haiku model, even when someone picks **Default** in `/model`. Listing the aliases `"sonnet"` and `"haiku"` in the `availableModels` allowlist handles models chosen by name. Adding `enforceAvailableModels` set to `true` makes **Default** become whichever listed model is available first. That second key needs v2.1.175 or newer, and an organization with managed settings must set it there.

```json
{
  "availableModels": ["sonnet", "haiku"],
  "enforceAvailableModels": true
}
```